Code that has to surround every other interceptor on an Anthropic SDK client, acting on the request earliest and on the response latest, goes at the front of the registration order. The SDK's middleware, which is its hook for running your code around HTTP requests, is layered so that every entry wraps the entry registered after it. The front position is `first` in each of these forms: `middleware=[first, second]` in Python, `option.WithMiddleware(first, second)` in Go, and `.addInterceptor(first).addInterceptor(second)` in Java. Its "before" code opens the sequence and its "after" code closes it.